**Q: We're on Claude Enterprise and our research group asked me, as the Organization Owner, to make the Scientific Problem Selection skill available. What are the steps from start to finish?**

For a Team or Enterprise organization in Claude.ai, an Organization Owner does the following:

1. Download the ZIP file for the scientific-problem-selection skill.
2. Open Organization settings, search for "Skills", click the first result, and confirm that the switches for skills and for code execution are both on.
3. Open your organization's skills and plugins.
4. Select the add button at the top and upload the skill zip file.

Step 2 is a requirement: skills and code execution both have to be turned on. These steps belong to the Organization Owner role, and individual users follow a separate upload path through their own skills in Claude.